Claude Platform on AWS, the Anthropic-operated Claude offering reached through an AWS account, expects four things to be in place before a first API call, apart from IAM permissions:

1. An active AWS account that holds a subscription to Claude Platform on AWS.
2. The AWS CLI, both installed and configured.
3. Outbound web identity federation, an STS capability, enabled on the account as a one-time step.
4. The ID of your workspace.

IAM permissions for the calling principal are a separate requirement on top of these four.